By default, nothing that a Claude Managed Agents agent works out during a session reaches its next session. A user may explain how they like reports laid out, and the agent may discover and correct an error of its own, but that state is lost at session end and the following session opens with a fresh context. The feature that bridges this gap is the memory store, currently in beta. It lets the agent bring preferences, conventions, past mistakes and domain context into later sessions.